**Tool call syntax in Programmatic Tool Calling code**

In Programmatic Tool Calling (PTC) on the Claude API, a tool appears in Claude's code as a Python function whose argument is a single dictionary containing the tool's input. The Claude Cookbook example of November 24, 2025, run with `claude-sonnet-4-6`, called its mock budget tool from the code execution environment like this:

```python
get_custom_budget({'user_id': emp_id})
```

Each such call showed up in the response as a Tool Use block with matching input, for example `{"user_id": "ENG003"}`.